Claude's expanded interactive connector features, which let a supported tool open beside the conversation or in full screen, were rolling out on the web and in the Claude desktop app as of Anthropic's announcement on November 10, 2026. The rollout covered all plans. It was part of the new Claude experience, which brings chat and Cowork together. A user sees the features once their account has been updated with the new Claude or their organization turns it on.